**No sign of my version in the list. Is a resend duplicate-proof now?**

*Create a version gave me a 5xx. I listed the plugin's versions and nothing newer is mine. I take it resending can't possibly double up?*

Resend, but a duplicate remains possible. The rule in Claude Platform's Plugins API has two branches. If one of the newer versions is yours, meaning its `created_by` is an `api_actor` with your key's `api_key_id`, go on with that version. Otherwise, send the upload again.

If the first attempt is stored after all, the plugin ends up with two identical versions. No endpoint accepts an `Idempotency-Key` to prevent that, and a single version cannot be deleted. Wait with backoff between uploads, and stop at a limit of your own.